**`data/end_to_end_results.json`**

`data/end_to_end_results.json` is a checked-in file in the July 2024 Claude Cookbook guide on Retrieval Augmented Generation (RAG). It holds a recorded run of Promptfoo, an open source LLM evaluation toolkit, that compared Claude 3 Haiku (label "Haiku: T-0.0") with Claude 3.5 Sonnet (label "3.5 Sonnet: T-0.0"). Re-running the Promptfoo eval overwrites the file, and the new contents cover whichever models are listed in `promptfooconfig_end_to_end.yaml`.